**Worked example: when prompt caching pays off on Claude Opus 4.8**

Suppose a support bot sends the same 100,000-token product manual to Claude Opus 4.8 with every question. Prompt caching bills that repeated content at write and read rates, all quoted per million tokens (MTok):

| Item | Rate | Cost for 100k tokens |
| :---- | :---- | :---- |
| Base input | $5 / MTok | $0.50 |
| 5-minute cache write | $6.25 / MTok | $0.625 |
| 1-hour cache write | $10 / MTok | $1.00 |
| Cache read | $0.50 / MTok | $0.05 |

Compare one write plus later reads with sending the manual uncached each time. Two uncached requests cost $1.00. A 5-minute write and one read cost $0.675, which is already cheaper. A 1-hour write and one read cost $1.05, slightly more, but by the third request the 1-hour option totals $1.10 against $1.50. Replies are billed separately at $25 / MTok, and work sent through the Batch API gets 50% off input and output.

The 10% read ratio of Claude Opus 4.8 does not hold for every model. Reads cost 5% of base input on Claude Opus 5.6, Claude Opus 5.5, Claude Sonnet 5.6 and Claude Sonnet 5.5, and 2.5% on Claude Fable 5.2, Claude Mythos 5.2, Claude Fable 5.1 and Claude Mythos 5.1. Models outside those two groups pay 10%.

On Claude Opus 5.6, priced at $4 input and $20 output per MTok, one read of the manual costs $0.02. That model keeps the 1M-token context window and 128K max output, moves the reliable knowledge cutoff from January 2026 to October 2026, always has adaptive thinking on, and defaults to `medium` effort where Claude Opus 4.8 defaults to `high`.